**Q: I've been away from Claude Code for ages. Back in the 1.0.112 days I pressed Ctrl+R to see the transcript, and I assume that binding stayed put through 2.0.0?**

It didn't. Claude Code 1.0.113 moved the keybinding for toggling the transcript from Ctrl+R to Ctrl+O. That release also deprecated piped input in interactive mode.

Ctrl-R got a different job soon afterwards. Version 1.0.117 added Ctrl-R history search, which recalls previous commands the way bash and zsh do. The 2.0.0 release notes list the same shortcut again, as "Ctrl-R to search history." After those changes, Ctrl+O toggled the transcript and Ctrl-R searched history.